**How text and tool inputs arrived in a stream**

When Claude streamed a reply through the Claude API, ordinary text and tool use inputs reached the client in different forms. A tool's input showed up as partial JSON strings, whereas written output showed up as text content updates. The first kind was called an input JSON delta and the second a text delta. Together they were the two types of content block delta recorded in a reference answer of the evaluation set for the Claude Cookbook's RAG (retrieval augmented generation) guide, which dates from July 2, 2024.